Turning on Data Access logs gives a Google Cloud project a record of its requests to Claude Models on Google Cloud (Anthropic managed). This type of Cloud Audit Logs is off by default. Open the project's audit log settings and enable it for `claude.googleapis.com`, the service that serves the API. Select every Data Access log type when you do so, because the API's routes don't all use the same one.